Moderating in batches is a way to lower the cost of content moderation with Claude. The application gathers several user messages, includes them all in the context of one prompt, and asks Claude to assess which of them should be moderated. The technique is meant for situations where real-time moderation isn't necessary. Anthropic's Python example of it is a function named `batch_moderate_messages`, which handles an entire list of messages with a single Claude API call.